**What travels with a replayed thinking block**

When a `thinking` block written by Claude Fable 5.1 is sent back to the Claude API several turns later, it carries information about its origin. One piece identifies Claude Fable 5.1 as the producing model. A second piece is the conversation record, and a third is the thinking block that came before it. Producer and conversation are recorded side by side, as separate items. All three are recorded in the block's `signature`.